A consultant at a small IT firm looks after a client's Microsoft business data. In one week she has to fix individual records, load thousands of new rows, change table definitions, adjust who can see what, and ship her changes to another environment. She wants to know whether one add-on for her coding agent covers all of that.

The Microsoft Dataverse plugin, listed in the Claude plugin marketplace on claude.com, is a plugin for coding agents with that scope. It covers record CRUD (create, read, update and delete), bulk data operations, advanced queries, schema and metadata, administration, security, environment management, and solution lifecycle. It does this work through three kinds of workflow: MCP, CLI (command-line interface), and SDK (software development kit). Each job on her list falls under one of those eight areas.